Claude Models on Google Cloud (Anthropic managed) ties access and billing to a team's existing Google Cloud setup. For access, the team uses the Google Cloud IAM credentials it already has. For payment, usage draws down the team's Google Cloud commitment and is billed on a single Google Cloud invoice. Anthropic stated these terms on its page for the November 17, 2026 webinar "Build Agents with the Claude Platform on Google Cloud."